Packages may be missing from the code execution environment where an Agent Skill runs, and on the Claude API they can't be installed at runtime (claude.ai does allow installs from npm and PyPI). A Skill author therefore lists every required package in the instructions and confirms that each one is available. For reading a PDF in Python, a vague line such as "Use the pdf library to process the file" wrongly assumes installation. The explicit version names `pypdf`:

````markdown
Install required package: `pip install pypdf`

Then use it:
```python
from pypdf import PdfReader
reader = PdfReader("file.pdf")
```
````